Two years of patches have piled onto the spending report of a pottery-supply shop's Claude assistant. The script calls `/v1/organizations/usage_report/messages` and `/v1/organizations/cost_report`, then stitches results together by hand whenever someone asks for a breakdown those calls don't offer. The cost report, for instance, groups only by workspace or description.

Those two endpoints make up the Usage and Cost API, which is a legacy API supported for Claude Console organizations. Its newer counterpart is the Usage and Cost Analytics API. It is in beta and reports usage and cost with more grouping and filtering dimensions; its cost endpoint can, for example, show Claude Code cost per user with `products[]=claude_code&group_by[]=actor`.

An existing integration like the shop's can be moved over, and Anthropic's guide "Migrate from the Usage and Cost API" covers how. New integrations should use the beta API from the start.